**What role do I need to set up our encryption key?**

*We use more than one Claude product. Who's allowed to configure customer keys on each?*

The required role for customer-managed encryption keys (CMEK), where Anthropic encrypts certain stored data with a key from your own cloud key service, differs by product:

| Product | Role |
|---|---|
| Claude Platform | Organization Admin |
| Claude Platform on AWS | Admin |
| Claude Models on Google Cloud (Anthropic managed) | Claude Admin (`roles/claude.admin`) |
| Claude Enterprise | Owner or Primary Owner |

The first two rows are easy to confuse: Claude Platform asks for Organization Admin, while Claude Platform on AWS asks for Admin. On Claude Enterprise, either an Owner or a Primary Owner can do the setup.